# Worked example: covering an SSH build host from Claude Desktop on 3P

A team opens Code sessions over SSH to a shared build host. Their administrator has already put a `SessionStart` hook, which runs when a session starts, in the Claude Code managed settings on every laptop. It fires in local sessions, but remote sessions leave no log entry.

**Finding the cause.** Claude Code on the SSH host doesn't read the laptop's managed settings. To make the hook run in every remote session, the administrator deploys Claude Code managed settings on the host in the same way as on the devices. Plugin hooks follow another rule: in an SSH session they run on the remote host, within limits.

**Checking other settings sources.** The team's Code sessions also get a Claude apps gateway's `code` settings. Sessions follow those by default, as they do server-managed settings, so the administrator adds the hook there too.

**Reading the new log.** Some entries now have no prompt after them. One developer opened a session, typed half a message, and closed it. A session can start while the first message is being typed, which runs `SessionStart` hooks and MCP servers whether or not the message is sent. Claude began no turn, since it waits for the message.

**Confirming the conditions.** The laptops run Claude Desktop 20.3155.0, the first version in which SSH and WSL Code sessions can start early. The folder must already be trusted by the user, and for SSH, Claude Desktop must be connected to the host. In that case the host receives the organization's inference credential even though nothing was sent. Earlier versions start these sessions at the first message, and no configuration key turns early start off.